Zero Data Retention (ZDR) does not cover Claude Managed Agents, Anthropic's beta agent harness, apart from one case: self-hosted Managed Agents under Legacy ZDR. Self-hosted Managed Agents means the whole service running on the customer's own infrastructure. The lack of eligibility follows from the design. A session, which is a running agent instance, is a stateful resource, and its transcript persists until the developer deletes it. Sessions can be deleted at any time through the API.